Retaining thinking blocks from only the two most recent assistant turns takes two additions to a Python request on the Claude API: a beta flag and a context edit. This helps manage context and prompt caching once earlier turns have left thinking blocks in the history.

```python
client = anthropic.Anthropic()

response = client.beta.messages.create(
    model="claude-opus-5-6",
    max_tokens=16000,
    messages=[{"role": "user", "content": "Outline a plan for a CLI tool"}],
    betas=["context-management-2025-06-27"],
    context_management={
        "edits": [
            {
                "type": "clear_thinking_20251015",
                "keep": {"type": "thinking_turns", "value": 2},
            }
        ]
    },
)
```

The edit shown is thinking block clearing, a beta context editing strategy whose type name is `clear_thinking_20251015`.